**A pairing conversation about handing off work**

Two developers are reading the event stream of a Claude Managed Agents multiagent session (beta), in which a coordinator agent delegates to subagents that each run in a separate thread.

**Ines:** The coordinator sent a worker the task "summarize that file like we discussed". The report is useless.

**Tomas:** The worker wasn't part of any discussion. A subagent sees none of the coordinator's conversation. Threads share the container's filesystem, so the file was reachable, but the task never gave a path. It also needed the constraints and the shape of the report.

**Ines:** Should it have been delegated at all? It's one short file.

**Tomas:** Probably not. Every handoff means a round-trip plus explaining the job from scratch, which a small single-step task doesn't repay. Researching six sources in parallel would repay it, and so would a pile of reading that would otherwise crowd the coordinator's context.

**Ines:** I also noticed the spawn came back with no findings in it.

**Tomas:** That's the design. Spawning returns at once, and the report reaches the coordinator in a later turn.

**Ines:** Where do we put the fix?

**Tomas:** In the coordinator's `system` prompt. It should cover who gets which work, how many run together, what stays with the coordinator, what's too minor to hand off, and which jobs start a dynamic workflow run, the mechanism for work with very many pieces. Something like this:

```text
Give each independent source to one Researcher, up to four at a time.
In every task, state the input path, the output path, the date range
and the report format. Read single short files yourself. For hundreds
of documents, start a workflow run. Write the final summary yourself.
```